Auto mode became the starting mode for new Code sessions on Claude Opus 4.6 and Claude Sonnet 4.6 in Claude Desktop v20.24353.0 (2027-01-05), for third-party (3P) deployments. This matched what newer models already did. It doesn't apply where the user or a setting has chosen another mode. An administrator can turn Auto mode off for all models by setting `autoModeEnabled` to `false`.